**The `mcpServers` key in Claude for Desktop's configuration**

`mcpServers` is the key in `claude_desktop_config.json`, the Claude for Desktop configuration file, under which Model Context Protocol (MCP) servers are added. Each server appears beneath it by name. Claude for Desktop displays its MCP UI elements only when at least one server is properly configured. This macOS/Linux example holds a single Ruby server named "weather":

```json
{
  "mcpServers": {
    "weather": {
      "command": "bundle",
      "args": ["exec", "ruby", "weather.rb"],
      "cwd": "/ABSOLUTE/PATH/TO/PARENT/FOLDER/weather"
    }
  }
}
```